**Design note: where programmatic tool calling can be deployed**

This note records the availability of programmatic tool calling, the Claude Platform feature that has Claude invoke an application's tools from code in a code execution container rather than going back through the model for every call.

**Platforms.** The feature is stable, and that status applies on the Claude API, on Claude Platform on AWS, on Claude Models on Google Cloud (Anthropic managed), and on Microsoft Foundry (hosted on Anthropic).

**Models.** Nineteen model IDs support it:

- `claude-fable-5-2`
- `claude-mythos-5-2`
- `claude-fable-5-1`
- `claude-mythos-5-1`
- `claude-fable-5`
- `claude-mythos-5`
- `claude-mythos-preview`
- `claude-opus-5-6`
- `claude-opus-5-5`
- `claude-opus-5`
- `claude-sonnet-5-6`
- `claude-sonnet-5-5`
- `claude-sonnet-5`
- `claude-haiku-5-5`
- `claude-opus-4-8`
- `claude-opus-4-7`
- `claude-opus-4-6`
- `claude-sonnet-4-6`
- `claude-opus-4-5-20251101`

**Dependency.** Requests need the code execution tool, and the minimum tool version is `code_execution_20260120`. Later versions qualify as well. Claude's Python runs in that tool's sandboxed container, where it can combine several tool calls with logic that prepares inputs and processes outputs. Intermediate results stay out of the model's context window.

**Data retention.** The same dependency determines how data is handled. Code execution containers retain data for up to 30 days, and because programmatic tool calling is built on them, it is not eligible for zero data retention (ZDR).